**Troubleshooting: every token is billed at a frontier model's rate**

*Symptom.* An application on Claude Platform routes all of its requests to one highly capable Claude model. Quality is good, but spend is higher than the budget allows, and much of the traffic is high-volume work that does not look demanding.

*Cause.* With a single model doing everything, routine tokens and difficult tokens are charged at the same model's rate.

*Remedy to consider.* Replace the single-model design with a multimodel strategy, in which a frontier model (one at the top of the capability range) is teamed with a lower-cost model. The point of the pairing is to reduce cost by getting most tokens billed at the cheaper model's rate.

When the expense comes from sheer volume, the orchestrator-worker pattern matches the problem. An orchestrator model delegates the bulk of the work to worker models with a lower cost. If the workload is instead mostly steady execution interrupted by a few difficult calls, the other common pattern applies: an executor model does the work and escalates those hard decisions to an advisor model.

*Checking the change.* Build benchmark tests specific to your use case and run them with your actual prompts and data. Compare accuracy, response quality and handling of edge cases, then weigh the performance against the cost.